A DevOps engineer is filling in a config file for a service that starts agent runs. One value says where the agent's built-in tools will execute, and he has typed the friendly label his team uses for that sandbox, "build box #2".

That label will not fit. In the beta Create Session endpoint for Claude Managed Agents on Amazon Bedrock (`POST /anthropic/v1/sessions`), the required `environment_id` field is the ARN of the sandbox where the session's built-in tools run. It must begin with `arn:`, may be up to 2048 printable ASCII characters long, and may contain no space and no `#`. He should paste the sandbox's ARN. To catch typos before sending, he can check the value against the field's pattern:

```
^arn:[!-"$-~]*$
```

The 2048-character maximum needs a separate length check.